Matter-level work spanning files and apps usually arrives late in a legal pilot, once a team is ready to go beyond single documents, and that is when Claude Cowork tends to enter. Before it come the Microsoft 365 add-ins, which carry the team's work into Outlook, PowerPoint, Excel and Word. Earliest of all are skills and plugins, chosen for low risk and high reuse. Anthropic's Claude for legal adoption roadmap reports this order for most pilots.